**Consumer Terms of Service and the Claude Science desktop app**

Anthropic's Consumer Terms of Service, found at anthropic.com/legal/consumer-terms, governed use of the Claude Science desktop app for Pro and Max users. Team and Enterprise users fell under a different agreement, the Commercial Terms. The standalone desktop app is closed, with access having ended on December 16, 2026 (January 8, 2027 for Enterprise), and Claude Science is now part of Claude.